**Refusal fallback middleware names in each Claude SDK**

Each name below is the beta client-side component that retries a Create a Message request after `stop_reason: "refusal"`.

| SDK | Name |
| --- | --- |
| Python | `BetaRefusalFallbackMiddleware` |
| TypeScript | `betaRefusalFallbackMiddleware()` |
| C# | `BetaRefusalFallbackHandler` |
| Go | `betafallback.BetaRefusalFallbackMiddleware()` |
| Java | `BetaRefusalFallbackInterceptor` |
| PHP | `RefusalFallbackMiddleware` |
| Ruby | `Anthropic::BetaRefusalFallbackMiddleware` |

Neither the Rust SDK nor the `ant` CLI includes this middleware.